Not every combination of task model and guidance model is allowed with the Claude Messages API advisor tool (beta): the advisor must be a valid partner for the executor. A Claude Sonnet 5 executor with a Claude Opus 5.6 advisor is one working pair, and in that setup each consultation is charged at Claude Opus 5.6 rates. You state the advisor by putting its ID, here `claude-opus-5-6`, in the required `model` field of the `advisor_20260301` tool definition.